When streaming is out of reach and `max_tokens` has to stay above 21,333, one way remains to get a non-streaming Messages request past the Anthropic TypeScript SDK's long-request check, which would otherwise throw an `AnthropicError`. Supply a `timeout` in milliseconds, either for the whole client or for the single call:

```typescript
// params holds max_tokens, messages and model
await client.messages.create(params, { timeout: 120 * 1000 });
```

Any value at all switches the check off. Prefer streaming or a lower `max_tokens` whenever either one is workable.